**`agent.message` and `agent.thinking` previews**

`agent.message` and `agent.thinking` are the two event types that a Managed Agents (beta) stream in the Claude API can preview through `event_deltas[]`, and the type decides what follows `event_start`. An `agent.message` preview streams `event_delta` events that carry `content_delta` fragments. An `agent.thinking` preview is start-only: no `event_delta` events follow it, and the buffered (final) `agent.thinking` event with the same id concludes it.

```json
{
  "type": "event_start",
  "event": {
    "type": "agent.thinking",
    "id": "sevt_011CZkZGPp1iBcp4kaQSihUm"
  }
}
```